Luis edits his project's `.env` in another editor while Claude Code is running, and a generator script sometimes rewrites it too. His workaround reacted only to Claude's own edit tools and missed both cases.

The FileChanged hook event fits better. A hook is a handler Claude Code runs automatically, and this one fires when a watched file changes on disk. Detection comes from a filesystem watcher, not from looking at tool calls, so the origin doesn't matter: an `Edit` or `Write` call, a script Claude launches with `Bash`, or a process outside Claude Code all trigger it. Reloading environment variables after project configuration changes is a common use.

```json
{
  "hooks": {
    "FileChanged": [
      {
        "matcher": ".env",
        "hooks": [
          { "type": "command", "command": "/path/to/reload-env.sh" }
        ]
      }
    ]
  }
}
```